**`TUNNEL_TOKEN`: which container receives it and how to set it**

`TUNNEL_TOKEN` carries the tunnel token in a Docker Compose deployment of MCP tunnels on Claude Platform (research preview). Among the long-running containers, `cloudflared` alone lists it under `environment`, and `mcp-proxy` does not receive it. Export the variable on the host before running `docker compose up -d`, using the line that matches your install path:

```bash
# Programmatic flow: read the file in data/
export TUNNEL_TOKEN=$(sudo cat data/tunnel-token)

# Manual flow: paste the value copied from the Claude Console
export TUNNEL_TOKEN='eyJ...'
```